Picture two jobs on Claude Opus 5.5: an interactive coding tool where a person watches the answer arrive, and an overnight run that summarizes a backlog of tickets. The overnight run fits the Batch API, which handles requests asynchronously for half price. The interactive tool can pay premium rates for generation at up to 2.5x more output tokens per second, an option called fast mode. Each job has to pick one of the two, because batch processing does not support fast mode.